**One command for every workshop task**

Verifying a setup, running the guided demo, launching a use-case exercise and clearing memory files all go through the same program in the Agent SDK Workshop, which teaches the Python Claude Agent SDK from the `anthropics/agent-sdk-workshop` repository. That program is the `./workshop` command. A participant on Windows puts `python` in front of it, so the setup verification is typed like this:

```bash
python workshop check
```